On the operations dashboard of a hotel booking assistant, every Messages API 429 lands in one bucket labeled `rate_limit_error`. The team can't see which failures came from reaching a per-minute ceiling and which came from traffic climbing too fast.

The error type can't separate them. A ramp limit, the Claude API's cap on how fast token usage on a model can grow, returns a 429 with type `rate_limit_error`, exactly as an ordinary rate limit does. On the Messages API, the distinguishing field is `error.details.error_code`, which is `ramp_limit_exceeded` for a ramp limit. This Python function checks a parsed error body:

```python
def is_ramp_limit(body: dict) -> bool:
    details = body.get("error", {}).get("details") or {}
    return details.get("error_code") == "ramp_limit_exceeded"
```

With that check, the dashboard can chart ramp limit responses in one bucket and rate limit responses in another.